**Besides the ones named for feature flags and their rules, does the Wingify plugin for Claude have any other tools that start with "fe_"?**

Two more tools in the Wingify plugin for Claude carry the `fe_` prefix without naming a feature flag or a flag rule. One is `fe_get_fme_metrics_tool`, which gets FME metrics, going by its name. The other is `fe_list_projects_and_environments_tool`, which lists projects and environments. They sit alongside the plugin's `fe_` tools that create, get, list, update, toggle and delete feature flags and feature flag rules. Wingify is listed in the Claude marketplace as a plugin for analyzing experimentation performance and managing testing campaigns from Claude.